**`auto` on `write` and `web_fetch` for a ticket-reading agent**

The `auto` permission policy in Claude Managed Agents (beta) lets the server allow a call, deny it, or pause it for approval. It suits `write` and `web_fetch` on an agent that reads customer tickets when `allowed_domains` limits `web_fetch` to the help center. A ticket that leads the agent to those tools can then only cause sandbox file changes or help center page loads, so neither tool needs `always_ask`. These are the two Python items in the toolset's `configs`:

```python
{"name": "write", "enabled": True,
 "permission_policy": {"type": "auto"}},
{"name": "web_fetch", "enabled": True,
 "allowed_domains": ["help.example.com"],
 "permission_policy": {"type": "auto"}},
```